The lifecycle of Claude Sonnet 5 on Claude Platform is summed up by one status and two dates. Its status is Active (legacy), which reflects that the model is still available while Claude Sonnet 5.6 is now the current Sonnet model. It was released on June 30, 2026. Its retirement is listed as not sooner than June 30, 2027, which is a lower bound and not a scheduled shutdown day.